A chemist at a paint company built her own color-matching plugin, and IT's developer is asked to open it to the whole lab from a script. That cannot be done through the Plugins API for Claude Enterprise. A member-owned plugin lives in one member's personal marketplace, and access to it comes from shares. The owner grants them in claude.ai to every member, to a group, or to named members, so the chemist must make the change herself. The API can only list them:

```
GET /v1/organizations/plugins/{plugin_id}/shares
```

A listed share is no proof of access. If the organization has turned off a kind of sharing in its claude.ai settings, shares of that kind still appear in the list but give no one access while the setting is off. The list does not show whether it is, so the developer checks the claude.ai settings separately.